`is_error: true` is the flag that the Go and Java tool runners (beta) in the Claude API SDKs put on a tool result when a tool fails. In Go, the trigger is an error returned from the handler. In Java, it is an exception thrown from the tool's function. Neither runner currently supports intercepting that error on its way to Claude. To shape the content Claude reads, catch the failure within the tool and return content of your own in its place.